**Decision guide: can an organization use Claude Enterprise smart reports?**

Smart reports group a team's work with Claude into workstreams and show what that work costs. Four questions help settle whether the feature fits a Claude Enterprise organization.

**1. Does the organization use a configuration that rules reports out?** Smart reports aren't currently available with any of the following:
- customer-managed encryption keys
- a HIPAA configuration
- a hybrid deployment

Any one of these means that the feature is not available at present.

**2. Is zero data retention in place for Claude Code?** This setting narrows what a report can cover without removing the feature. An organization with zero data retention for Claude Code can get reports on chat and Cowork, but Claude Code itself stays outside them.

**3. What is the report meant to inform?** Anthropic says that smart reports help an organization understand adoption and plan investment. It also says that they aren't for evaluating individual performance or making employment decisions. A question about how a team has taken up Claude fits the stated purpose, while a question about how well one employee performs does not.

**4. How many reports are needed each month?** Each organization can run up to 10 a month at no charge. The allowance is counted for the organization, so it is shared across all the teams that get reported on.

Even an organization that passes all four checks starts without the feature active, because smart reports are off by default.